Claude Code on the web altered how new cloud sessions on a repository begin in the 2.1.334 release. A session now starts without waiting for a descriptive branch name. If no such name is ready when the session starts, the branch gets a random-word name in its place.